A contributor whose change departs from how the other SDKs behave records that divergence in the pull request description, never as a comment in the code. The baseline is that retry rules, credential precedence, environment variables, wire values, defaults, and the names of helpers and options agree across SDKs, while the language itself supplies API shape, naming style and structure. This is one of the library design rules set out in the `CLAUDE.md` of Anthropic's `anthropic-sdk-rust` repository.